A question for Claude in Rust begins as a user message, created with `MessageParam::user`. It is wrapped in an array and combined with the model `Model::ClaudeOpus5_6` and a `max_tokens` value of 1000. The Anthropic Rust SDK gathers these pieces through `MessageCreateParams::builder()`. The Messages API call is asynchronous, so it is awaited, in the form `client.messages().create(params).await?`.

```rust
let client = Client::from_env()?;
let question = MessageParam::user(
    "What should I search for to find the latest developments in renewable energy?",
);
let params = MessageCreateParams::builder()
    .model(Model::ClaudeOpus5_6)
    .max_tokens(1000)
    .messages([question])
    .build();
let message = client.messages().create(params).await?;
```